**Starting a Claude Cowork session**

Claude Cowork shares one home with chat, and a session begins from the message box:

1. Open Claude at claude.ai, in the Claude Desktop app, or in the Claude mobile app.
2. Select "Cowork" in the message box.
3. Describe the task to complete.
4. Review Claude's approach, then let it run.

A message box that shows no "Chat" and "Cowork" options means the account has the new Claude experience. Step 2 is skipped in that case, because every conversation can take on a Cowork task.